A ticket-resale site runs a support assistant on the Claude API. When a stadium tour goes on sale, traffic jumps within minutes and requests start failing with 429 errors. The developer checks the organization's limits on input tokens per minute (ITPM) and output tokens per minute (OTPM) and finds usage well below both.

The likely cause is a ramp limit. On the Claude API, a ramp limit caps how quickly an organization's token usage on a model can grow, so a sharp increase can produce a 429 while ITPM and OTPM still have room. A burst of requests sent within a few seconds can also count as a sharp increase. The developer should wait at least the number of seconds in the `retry-after` header, hold traffic where requests succeed, and raise it gradually.